**A local Code session ended and will not resume**

A user of Claude Desktop on 3P (third-party) may see a Code session on their own device end, at the next message or some time afterward, with no way to resume it. Their Code routines configured to run on the device may be on hold too. Both effects follow when an administrator applies the managed setting "Disable local Code sessions". The routines stay held while that setting, the key `disableDesktopLocalSessions`, remains set.